The `files` permissions in Google Cloud IAM for Claude Models on Google Cloud (Anthropic managed) number four. `files.create` authorizes `POST /v1/files` and `files.delete` authorizes `DELETE /v1/files/{file_id}`; among the predefined roles, only `roles/claude.admin` and `roles/claude.user` have them. `files.get` authorizes `GET /v1/files/{file_id}` together with `GET /v1/files/{file_id}/content`, and `files.list` authorizes `GET /v1/files`; these two are in the admin and user roles and in `roles/claude.viewer`.